Microsoft Foundry keeps to the Claude API lifecycle schedule for Claude models. A Foundry request sends the deployment name, and deployments default to the Claude API model ID, or to the alias where one exists; for Claude Sonnet 5.6 that default is `claude-sonnet-5-6`. Claude Models on Google Cloud (Google managed) handles lifecycle differently by setting its own dates. It offers three kinds of endpoint: global, multi-region and regional.